Owen's fitness-coaching startup streams group seminars through a Zoom webinar embedded in its web app. He wants a small counter showing how many people are watching, and he wants the message area to notice when the rules for audience messages shift mid-session.

Two webinar-specific events in the Zoom Meeting Web SDK cover this, according to the Zoom plugin's Meeting SDK webinars reference in anthropics/knowledge-work-plugins. The `webinar-allow-attendee-chat` event fires when chat permissions change. The `webinar-attendee-status` event fires when the attendee count is updated, and the number arrives in `payload.attendeeCount`.

```javascript
client.on('webinar-allow-attendee-chat', (payload) => {
  // Chat permissions changed
});

client.on('webinar-attendee-status', (payload) => {
  // Attendee count updated
  console.log('Attendees:', payload.attendeeCount);
});
```

Owen updates his counter from `payload.attendeeCount` in the second handler and refreshes his chat panel in the first.